Strict tool use on the Claude API, turned on by setting `strict: true` on a tool, follows the same schema rules as JSON outputs. Both rely on the grammar pipeline behind structured outputs, and both take standard JSON Schema with some limitations. A keyword that is unsupported for one is unsupported for the other, so the same list of limitations applies to a tool's schema and to a response schema. Some rules and limits are different on Claude 5.5 and earlier models.